**It's only a toggle, so turning the Compliance API off is fully reversible, isn't it?**

*We're rewriting our integration over a weekend. I figured I'd flip Anthropic's Compliance API off on Friday and back on Monday with no harm done.*

The setting is reversible, but the data loss is not. Activity and transcripts that aren't captured while the Compliance API is off can't be recovered later, even after you turn it on again. A Friday-to-Monday pause would leave a permanent gap in the Activity Feed (your organization's activity events) and, for Claude Enterprise organizations, in local session transcripts.

Activity Feed events from before Friday aren't deleted. Access Transparency events are the exception to the gap: for an enrolled organization they continue to be recorded and become readable once the Compliance API is back on.